A junior lab technician, Tomasz, needs to email his supervisor from the bus. He wants help with the wording but worries that the email will go out before he has read it.

With Claude on Android, available on all Claude plans, he reviews the draft and sends it himself. The steps are the same for texts and emails:

1. He asks Claude for a draft, for example "Draft an email to my supervisor about the project update."
2. Claude prepares the content and shows a preview.
3. He taps the message card, which opens his messaging or email app.
4. He reviews the pre-filled content and makes any changes.
5. He sends the message as he normally would.

Nothing needs to be copied out of the chat, because the draft arrives in the app already filled in. Claude does not have direct access to his contacts.